# Configuration audit: four shared defaults that break Compliance API calls

A team keeps these settings for every job that calls the Claude Compliance API. The key names are the team's own.

```yaml
default_limit: 1000
window_start: "2024-03-01T00:00:00"
tool_payload_cap: 0
cursor_retention_hours: 72
```

**`default_limit`.** A global page size assumes one maximum, yet `limit` ranges are set per list endpoint. A message like `limit: Input should be less than or equal to 1000` describes only the endpoint that sent it. Configure the value endpoint by endpoint.

**`window_start`.** The timestamp lacks a UTC offset, so the local session list (sessions that run on users' machines) refuses it with `created_at.gte: Input should have timezone info`. Text that is not a date at all fails with a message such as `created_at.gte: Input should be a valid datetime or date, invalid character in year`. Use RFC 3339 with an offset: `2024-03-01T00:00:00Z` or `2024-03-01T00:00:00+00:00`.

**`tool_payload_cap`.** This feeds `tool_use_input_max_bytes` and `tool_result_max_bytes` on the local and remote session messages endpoints, and the author meant "as much as possible". The value for the server maximum is `-1`. Apart from that, only positive byte counts are valid, which rules out `0`.

**`cursor_retention_hours`.** On `GET /v1/compliance/apps/sessions/local/{session_id}/messages`, a saved `page` cursor stops working 24 hours after its walk (one pass through the pages) started. Holding it for 72 hours gains nothing. Record the walk's start time, and once the day has passed begin again without `page`. That second walk omits messages that have since aged out of the retention period.

Every rejection named above is a 400 `invalid_request_error`, and resending the request unchanged does not clear it.